**Tools named for projects, locations and crawler IPs**

Projects, with their keywords and competitors, appear in three tool names of one Claude marketplace plugin: `management-projects`, `management-project-keywords` and `management-project-competitors`. Keyword lists and locations add `management-keyword-list-keywords` and `management-locations`, which brings the management group to five. Crawler IPs appear in two more names, `public-crawler-ips` and `public-crawler-ip-ranges`, and the list also includes `batch-analysis` and `doc`. All nine belong to the Ahrefs plugin for Claude.